**Q: "Auth failed" on the Zoom Video SDK Linux bot. Where do I look?**

At the credentials used to make the token. The partner-built Zoom plugin's Video SDK Linux session-join example, in Anthropic's knowledge-work-plugins repository, resolves an "Auth failed" error by checking the `SDK_KEY` and `SDK_SECRET` used in JWT generation. In the example's Python generator, the key goes into the payload as `app_key` and the secret signs the token with HS256. Both start out as placeholders:

```python
SDK_KEY = "YOUR_SDK_KEY"
SDK_SECRET = "YOUR_SDK_SECRET"
```

The signing happens on this line:

```python
token = jwt.encode(payload, sdk_secret, algorithm="HS256")
```

Confirm that both values are your actual SDK credentials.